The "Shipping a skill" checklist in the CONTRIBUTING-skills.md template of Anthropic's single-agent-loop-kit repository opens with two items about ownership and naming:

```markdown
- [ ] It has a named owner.
- [ ] Its name is not taken. Two skills with one name must fail to load, not replace each other.
```

Both must be true, along with every other item on the list, before a skill is ready for review. A name collision is meant to surface as a load failure.